# Model Context Protocol: The Basic Architecture

Model Context Protocol (MCP) is a communication layer that supplies Claude with context and tools while sparing the developer a great deal of tedious integration code. A developer who adopts MCP does not build every tool function by hand. Specialized servers take on that work instead.

## The two roles

The protocol names two parties, and the naming can surprise newcomers because a machine already called a "server" takes the client role.

- **MCP Client.** This is the developer's own server. It connects to one or more MCP Servers, and the same server also exchanges messages with Claude.
- **MCP Server.** This is a specialized server that stands between the MCP Client and an outside service.

The developer's server therefore communicates in two directions: with Claude on one side and with its MCP Servers on the other.

## What an MCP Server holds

An MCP Server contains three kinds of things:

1. Tools
2. Prompts
3. Resources

A tool consists of a schema, which defines it, and a function, which carries it out.

## What an MCP Server connects to

Each MCP Server is an interface to an outside service, such as GitHub, AWS, or a database. It can be thought of as a wrapper around that service. The tools inside it come pre-built, so a developer can start using them immediately after connecting.

An application that needs two outside services can connect its one MCP Client to two MCP Servers. Each of those servers carries its own tools, prompts, and resources, and each one calls its own outside service.